While reading traffic logs, a network engineer named Yusuf notices that his proxy strips the label describing the response format on streamed replies from Amazon Bedrock. Developers using Claude Code behind that proxy haven't complained, and text still appears progressively. He wants to know why.

The label is the `Content-Type` header, which Amazon Bedrock sets to `application/vnd.amazon.eventstream` on its binary `InvokeModelWithResponseStream` responses. If a gateway drops or blanks that header, Claude Code assumes the body is Amazon Bedrock's event stream and decodes it. A body that the gateway passed through unmodified therefore keeps streaming.

The assumption works only while the body is intact. If the proxy also re-emitted the stream as server-sent events, Claude Code couldn't decode it and would fall back to a slower non-streaming path. Gateways must forward the body and headers as sent, so Yusuf restores the header anyway.